**The run_prompt, run_test_case, run_eval pattern**

The pattern formed by `run_prompt` (get Claude's output for one test case), `run_test_case` (run and grade one case) and `run_eval` (process the whole dataset) comes from the Python examples in the Claude Academy course "Claude with Amazon Bedrock". Simple as it looks, the course presents this structure as the foundation that most AI evaluation systems are built on. Orchestrating the tests is the easy part. The complexity lies in the grading logic and in prompt optimization.